Claude Managed Agents offers developers two starting points for deploying a first agent with memory. One is the Claude Console, and the other is Anthropic's CLI, a command-line interface that Anthropic described as new when it announced memory in public beta on the Claude Platform.